# Worked example: a Cowork task with an external drive on a Mac

Mira uses Cowork in Claude Desktop v5.11492.0 (released 2026-11-12) on macOS. Her task runs on her computer with restricted network access, and her deployment doesn't use its own model provider.

**Connecting the folder.** The task already uses `~/reports`. Inside it, a link named `archive` leads to a folder on an external drive. Mira tries to connect `~/reports/archive` by its path, and Claude refuses. Since this release, a path is rejected when it passes through a link inside a folder that such a task uses and the link leads outside that folder. She picks the folder at its real location on the drive instead.

**Getting a repository.** Claude clones a GitHub repository of report templates, and that works. Pushing an edit back doesn't. The release cut GitHub access in restricted-network tasks to clone and fetch, so `git push`, Git LFS and SSH remotes stopped working in them. A deployment on the organization's own model provider would have seen no change.

**Keeping the result.** Mira opens the finished file's menu and chooses Download. The option was added in this release for files from tasks that run on the user's computer, and it saves a copy to any location she selects.

**Unplugging.** She ejects the drive without quitting the app. On macOS, Claude was changed to try releasing a drive shortly after a command on it ends, so that ejecting is possible while Claude stays open.